A screenwriting app warns writers when a script is too long to send for feedback. The thresholds came from a web page that a developer scrapes once a week with a brittle script, and the scraper broke after a layout change. The app is about to add Claude Haiku 5.5 (`claude-haiku-5-5`) as an option.

Claude Platform has a supported way to get this information from code: the Models API. It lets a program query a model's limits and capabilities, so the app can ask for the values that apply to Claude Haiku 5.5 instead of parsing HTML or keeping constants. For reference, Claude Haiku 5.5 has a 1M token context window and a 128K token maximum output on the synchronous Messages API. The developer can retire the scraper and drive the length warning from what the Models API reports.